**Troubleshooting: `ant apply` reports "created", but the agent has produced nothing**

*What you see.* A shell script applies an agent file for Claude Managed Agents with the `ant` CLI (version 1.30.0 or later, which `ant apply` requires):

```bash
ant apply --yes agents/summarizer.md
```

The output lists the resource and its new ID:

```text
+ ./agents/summarizer.md  created    agent_011CYm1BLqPXpQRk5khsSXrs
```

The script ends there, and no summary appears anywhere.

*Cause.* The command did its job, which is to create or update the agent resource so that it matches the file. Running that agent is a separate action. In Managed Agents, a developer runs an agent by starting a session for it, and this script never started one. The same is true after an edit: an update changes the agent's configuration, and a session is still what runs it.

*Fix.* Add a step that starts a session. There are two places to do so:

- The `ant` CLI can start sessions, which suits a workflow that already lives in the shell.
- A Claude SDK can start them too, which suits an application that should run the agent from its own code.

Applying the agent from the command line does not tie it to the command line, so either choice works. The agent's ID is in the apply output and is also recorded in `claude-lock.json`, the lockfile that should be committed after the apply.

*What is not the cause.* Running `ant` from a script is supported. The CLI is usable interactively, in scripts and automation, and from Claude Code. The `--yes` flag above is correct as well, because without a terminal `ant apply` cannot ask for confirmation and would stop after printing the plan.